A revenue analyst testing the supplier side of a travel demo asked for a midweek rate cut, read the staged impact, and typed "That works — approve it." Nothing changed, and she suspects a bug.

It is the default behavior of the ACME Travel merchant portal in Anthropic's anthropics/commerce-agents repository. A staged change appears on a preview card, and the card's button is what applies it. An approval typed in chat applies nothing until the change is approved on its card, so her next step is to press that button.

If she wants a chat approval to be enough, one setting changes the rule:

```bash
MERCHANT_REQUIRE_HOST_APPROVAL=0
```

With `MERCHANT_REQUIRE_HOST_APPROVAL=0`, a chat approval can apply the change. Without it, the preview card's button remains the way a staged rate move goes live.